Residents of an apartment complex ask a PHP chatbot about the community handbook, which runs to many pages and accompanies every question as Claude's standing instructions. The developer wants that unchanging text reused from call to call.

Prompt caching on the Claude API fits a long, repeated system prompt like this one. In the Anthropic PHP SDK, the `system:` argument takes an array of text blocks, and the `cacheControl` marker belongs on the last block in that array. With the handbook stored in `$longSystemPrompt`, a request to Claude Opus 5.6 reads:

```php
$message = $client->messages->create(
    model: 'claude-opus-5-6',
    maxTokens: 16000,
    system: [
        ['type' => 'text', 'text' => $longSystemPrompt, 'cacheControl' => ['type' => 'ephemeral']],
    ],
    messages: [['role' => 'user', 'content' => 'Summarize the key points']],
);
```

Should the developer later split the handbook into several blocks, the marker moves to whichever block ends the array.